**We process raw data from the Zoom Meeting SDK in an Electron app and it gets unstable under load. What does the Zoom plugin recommend?**

The Zoom plugin for Claude, found under `partner-built/zoom-plugin` in the anthropics/knowledge-work-plugins repository, gives three measures for raw data instability in its Electron troubleshooting guide. The first is structural: apply bounded queues, meaning queues with a size limit, and separate the work into workers. The second is conditional: if the renderer process or the main process saturates, reduce your frame sampling rates. The third concerns teardown: ensure that the app unsubscribes gracefully when it leaves a meeting or runs its cleanup.